**Logic Versus Technology in the Intuition Pumps Framework**

The "Intuition Pumps for Scientific Problem Ideation" reference belongs to the scientific-problem-selection skill of Anthropic's Bio-Research plugin, and its "intuition pumps" are systematic prompts for generating research ideas. It says that research advances generally fall under one of three pillars: Perturbation, Measurement, or Theory/Computation. Each pillar is then divided into a Logic dimension and a Technology dimension, which the table compares.

| Pillar | Logic | Technology |
|---|---|---|
| Perturbation | Novel ways to manipulate biological systems, such as using CRISPR for deep mutational scanning | New tools for manipulation, such as developing base editors or creating whole-genome CRISPR libraries |
| Measurement | Novel applications of existing measurement tools, such as using tissue clearing to study liver fibrosis | New measurement capabilities, such as developing tissue-clearing techniques or super-resolution microscopy |
| Theory/Computation | Using computational tools to make discoveries, such as applying AlphaFold to identify protein functions | Building new algorithms or models, such as machine learning architectures for biological data |

Two techniques appear in both columns, and they make the contrast concrete. Tissue clearing counts as Measurement Technology when a scientist develops the technique, and as Measurement Logic when a scientist applies it to liver fibrosis. CRISPR falls under Perturbation Technology when the work creates whole-genome libraries, and under Perturbation Logic when the work uses it for deep mutational scanning.

The reference gives this classification a practical purpose. Understanding which area resonates with a scientist, it says, can help identify the scientist's niche and guide the generation of ideas.